Pressmaster changed the scale at which freelancers and agencies worked, according to Anthropic's case study on the startup. Independent operators managed 15 to 25 clients each through the platform, a category of work the case study says previously wasn't economically viable. They did it by sending interview prompts, collecting insights and letting the Claude-based system handle generation and repurposing. Small teams of three handled as many as 50 clients.